**Eligible entries in a model x effort x thinking sweep**

A model x effort x thinking sweep compares Claude API configurations for latency on an eval. Its models are all those in the current generation that the account can call; older ones join only if the project runs one now or the user asks. Each model is crossed with every effort level it accepts and with the thinking settings it accepts out of on, off and up-front thinking off. The current Models Overview, Effort Parameter and Thinking documentation supplies these values.